**Q: We uploaded a plugin to our Claude Enterprise organization a while ago and now have an improved build. How do I get it in there? And how would I get rid of the plugin if we retire it?**

Both actions are in the item's menu in **Organization settings**, where the plugin is listed on the **Inventory** tab of **Plugins & skills** or on the **Plugins** page. To add your improved build, open the menu and select **Upload new version**. To remove the item, use the delete option in that same menu.

These steps apply to plugins and skills that your organization uploaded, on Team as well as Enterprise plans. Uploading a new version leaves the earlier ones in place, because every version is kept.